`slack_workspace_id` is a parameter of List Slack Workspaces, the Claude API's beta Claude Tag endpoint at `GET /v1/organizations/claude_tag/slack_workspaces`. It looks up a single workspace by its Slack identifier. When that workspace is set up, the response's `data` holds it, and when it is not set up, `data` is empty. One case behaves differently: a workspace of a Slack Enterprise Grid that the organization has connected returns 404 until it is set up.